**Enterprise Admin API keys: names, reach and who may create them**

A Claude Enterprise organization is managed in claude.ai, and programs that manage or report on it authenticate with an Enterprise Admin API key. Both the Admin API and the Compliance API take this kind of key in an Enterprise organization. The same holds for every other API that the Enterprise Admin API key scopes page lists. A scope is a permission attached to the key, and the key reaches what its scopes allow.

Two other names refer to particular scope selections on this kind of key. When all of a key's scopes are Compliance API scopes, it is also called a Compliance Access Key. When its single scope is `read:analytics`, it is also called an Analytics API key.

Creating a key is restricted to two roles in the Enterprise organization, and they have unequal powers:

| Role | Scopes it can select |
| --- | --- |
| Primary owner | Any scope |
| Organization owner | Compliance API scopes only, and only on a key for their own organization |

It follows that an organization owner can produce a Compliance Access Key for their own organization, while any key there with scopes outside the Compliance API needs the primary owner.

Some scopes depend on earlier setup. The Compliance API has to be enabled before you create a key with Compliance API scopes. Access to the Claude Enterprise Analytics API has to be in place before you create a key with `read:analytics`.